Following the usual outline for connecting PingFederate to his hospital group's Claude Enterprise plan, Malik finds that his deployment does not line up with it, and sign-in still isn't working after an afternoon of attempts.

A gap like this is expected. PingFederate configurations vary significantly by version and deployment, so Claude's PingFederate steps (create an SP Connection, include `email` in the Attribute Contract, map it in the Adapter Mapping) describe only a general approach. For guidance specific to PingFederate, Malik contacts Claude's Support team. The same route applies to any admin who runs into issues with Ping single sign-on for Claude, on PingOne or PingFederate: contact Support and include the Ping environment details. Support is not the place for the ACS URL, Entity ID, or SCIM credentials, which come from the WorkOS setup flow.